A founder planning software for financial firms is drafting criteria for choosing a language model and would like to see how a peer framed the decision. Brendon Geils, founder and CEO of Athena Intelligence, listed four needs in Anthropic's case study on his company: "We needed a model that could reason through ambiguity, follow complex instructions, maintain quality across long workflows, and explain its reasoning within strict compliance frameworks." His conclusion was, "Claude was the best fit." The list reflects Athena's setting. Its customers work in regulated industries that demand accuracy, transparency and auditability at every step, and their data is spread over dozens of systems and is rarely clean. The verdict is Geils's own assessment for Athena's autonomous agent.